**Glossary: spend limit terms for Claude Enterprise administrators**

These terms come up when working with the Spend Limits API, which is available to Claude Enterprise organizations and not to Claude Platform (Claude Console) organizations.

**Per-user override.** A spend limit set on one specific member. Overrides are the only kind of limit that the Spend Limits API can write.

**Inherited default.** The limit a member receives when no override exists. It comes from the member's group, seat tier, or the organization. Administrators configure all three levels in claude.ai Organization settings, and no API call in this family changes them.

**Unlimited.** The state of a member with no cap, reported as an `amount` of `null`. A member can end up here by accident. `DELETE /v1/organizations/spend_limits/{spend_limit_id}` removes the override and returns the member to the inherited default, and when the group, seat tier, and organization all lack a default, nothing caps the member afterward.

**Increase request.** A member's request for a higher limit. It stays pending until someone resolves it. Writing a new cap with `POST /v1/organizations/spend_limits` does not count as resolving it: the override changes and the request is untouched. `POST /v1/organizations/spend_limit_increase_requests/{id}/approve` does both jobs at once, writing the override and resolving the request.

**`period_to_date_spend`.** The member's spend so far in the period, as a decimal string in minor units such as cents. The value is informational. When the spend reading is temporarily unavailable, the API returns `"0"` in this field and raises no error, so a zero can appear beside a member who is busy using Claude.

**Enterprise Admin API key.** The credential these endpoints require. `GET` calls need the `read:spend_limits` scope, and `POST` and `DELETE` calls need `write:spend_limits`.